**I'm new to this. Could someone show me a complete curl command for creating an org-wide webhook with the Claude API?**

This command creates an organization webhook endpoint named "Enforcement actions" that receives two event types:

```bash
curl https://api.anthropic.com/v1/organizations/webhooks \
    -H 'Content-Type: application/json' \
    -H 'anthropic-version: 2026-10-21' \
    -H 'anthropic-beta: webhooks-2026-10-07' \
    -H "Authorization: Bearer $ANTHROPIC_API_KEY" \
    -d '{
          "enabled_events": [
            "user_profile.enforcement_action_opened",
            "user_profile.enforcement_action_resolved"
          ],
          "url": "https://example.com/anthropic-webhooks",
          "name": "Enforcement actions"
        }'
```

Replace `url` with your own HTTPS address. Keep the `anthropic-beta` header, since this beta operation returns `404` without it. It also returns `404` until Anthropic turns the feature on for your organization, and organizations with HIPAA readiness enabled can't use it. Save `signing_secret` from the response, because no read returns it later.